# Evaluation guide: will this configuration tool work with the Claude Admin API?

Ask these questions before adopting a tool that configures a Claude Console organization.

**1. Does it send sensitive actions?** These are Admin API requests that change who has access, weaken protections, or move data. They are meant to be sent with a short-lived access token that has the `org:admin` scope.

**2. Can it send an access token?** If so, use one. If not, the tool fits one of the two cases for the exception for API keys; the other is an automated job that has to manage admins. An admin grants the exception by turning on **Allow API keys to perform sensitive actions** on the Claude Console's Security page. From then on, a leaked key can perform sensitive actions as well, so plan to turn the setting off when the tool no longer needs it.

**3. Does it set a workspace's External Storage or human review?** Look for `inference_data_privacy` in either request:

```
POST /v1/organizations/workspaces
POST /v1/organizations/workspaces/{workspace_id}
```

A Console Admin API key can't do this, exception or not.

**4. Does it manage OpenTelemetry destinations?** Adding, changing, or deleting one under `/v1/organizations/telemetry_destinations`, or adding or removing a workspace that it covers, is also closed to a Console Admin API key with the exception on.

**5. Which credential remains?** A yes to question 3 or 4 calls for an access token first. The same holds for the Google Cloud `data_controls` requests. When the tool accepts nothing but an API key, give it a personal key or service account key that's scoped to the organization, and keep the exception on while it's in use.